The MCP connector is a beta feature of the Claude API. It lets API users connect to Model Context Protocol (MCP) servers directly from the Messages API, with no need to build an MCP client. MCP is an open protocol for connecting AI models to data sources and tools, and the connector supports features such as tool calling.